**What gets cleaned up if the async loop dies partway?**

*Suppose a request fails or something throws while my program is waiting on a job. How does Anthropic's example Python loop for async tools on the Claude Messages API leave things?*

Its cleanup lives in a `finally` block, so it runs whenever the loop stops, including after a failed request or an error during a wait. The block does three things:

1. It adds to `messages` any final results that the loop hadn't sent.
2. It stops the work behind each call that is still running.
3. It ends each of those calls with a `failed` result in `messages`.

Steps 2 and 3 are separate because a `failed` result only informs Claude. The stored results take effect the next time you send the conversation.